**Five misconceptions about parallel tool use in the Claude API**

Parallel tool use means that Claude returns several `tool_use` blocks, each a tool call, in one assistant turn. These beliefs about it are wrong.

**"It has to be enabled."** It is on by default. Claude 4 and later models make parallel calls on their own when a request benefits from multiple tools. Prompting, in the system prompt or in user messages, raises the likelihood further on all models.

**"The off switch is a request parameter like `model`."** `disable_parallel_tool_use: true` belongs inside the `tool_choice` object and is not a top-level parameter.

**"Turning it off always produces one call."** The `tool_choice` type decides. Type `auto` gives at most one call per response. Types `any` and `tool` give exactly one.

**"Every model can be made to call exactly one tool."** Models without forced tool use reject `any` and `tool` with a 400 error. On them, the available limit is the "at most one" form of `tool_choice`:

```json
{"type": "auto", "disable_parallel_tool_use": true}
```

**"Claude Fable 5.1 batches calls as often as its predecessors."** Claude Fable 5.1 may issue fewer parallel calls than earlier models. The gap is most noticeable in long agent loops where the next reads are implied and never spelled out: custom coding agents, bash and text editor harnesses, and computer use. Standard function calling is not affected. For those loops, add an instruction telling the model to batch independent tool calls.